A freelance developer has been hired by a dental practice to automate what happens when its phones ring after hours. The practice uses Zoom Phone, and she wants guidance on the relevant API without reading Zoom's entire documentation tree.

One place to look is the Zoom Plugin, a partner-built Claude plugin kept in the anthropics/knowledge-work-plugins GitHub repository under `partner-built/zoom-plugin`. Its purpose is planning, building and debugging Zoom integrations, and it routes users to the right Zoom references. The plugin's phone skill carries a reference file devoted to Zoom Phone call handling API patterns:

```
partner-built/zoom-plugin/skills/phone/references/call-handling-patterns.md
```

That file covers the endpoints, the extension types they can target, common subsettings, a five-step implementation pattern and points where the API may drift. She can install the `partner-built/zoom-plugin` directory as a local Claude plugin.